A macOS user may see the system ask for microphone permission for the terminal when first switching on speech input in Claude Code. That prompt comes from the microphone check run when voice dictation is enabled, and it appears if the permission was never granted. To pick push-to-talk, run `/voice hold`; for one tap to start and another to send, run `/voice tap`. Disabling is done with `/voice off`, while plain `/voice` flips dictation on or off without changing the mode.